`addListener(EventType...)` is the call that registers SDK event listeners in the React Native Zoom Video SDK flow recommended by the video-sdk skill of the Zoom plugin for Claude. It comes after `initSdk` and before `joinSession(joinConfig)`:

```text
  -> initSdk
  -> addListener(EventType...)
  -> joinSession(joinConfig)
```

The listeners are therefore registered before the app joins a session. Later in the same flow, the app reacts to event callbacks to update its UI and session state.